The tunnel stack for Claude Enterprise MCP tunnels runs in your network and has one basic networking need: it must be allowed to open outbound connections. These containers link private Model Context Protocol (MCP) servers to claude.ai, and the tunnel client, `tunnel-client`, is the part that connects out to Anthropic. Reaching Anthropic through an HTTP forward proxy is also supported for the stack.